Each morning a production manager reads out the count of rejected parts, and the room barely reacts. The daily-production-report skill in the Claude for Manufacturing plugin turns such losses into dollars. As the skill puts it, "47 parts scrapped" does not land in a production meeting, while "$8,400 of scrap, 71% of it on one part number" does, and it is the same data multiplied by a cost.

```
Scrap × standard cost
Downtime × the plant's configured cost-per-hour
```

Scrap dollars are labelled as an estimate at standard cost wherever they are printed, for example "$180 scrap, estimated at standard cost", because they are exposure, not a booked loss. If the plant has no downtime rate, the downtime dollars are reported as unknown, never as $0.